**Where can I see my Claude API tier and limits?**

*I'm new here and have no idea what tier we're on. Do I have to trigger an error to find out how much we're allowed to send?*

There's no need to hit an error. The Claude Console shows your organization's current usage tier and its limits. A usage tier is the level that defines your organization's Claude API limits, and each tier has different spend limits and rate limits. The rate limits are currently measured in requests per minute, input tokens per minute, and output tokens per minute. Because organizations advance automatically based on usage thresholds, up to Tier 4, your tier can change, so check the Claude Console for the current one.